**One API key for several Claude Console Workspaces**

When a single API key has to work across several Workspaces in a Claude Console organization, it needs to be organization-scoped. That scope is available for personal keys and service account keys, which may alternatively be scoped to just one Workspace. A key that functions only in the Workspace where it was created, with no organization scope described for it, is the legacy kind known as a Workspace key.